**Claude Code's `claude plugin validate` keeps guessing my manifest's type from its fields. Can I force the marketplace checks? I assumed dropping the file into `.claude-plugin` would do it.**

Moving it there won't get you the marketplace checks unless the name is right. Inside a `.claude-plugin` directory, Claude Code validates any file not named `plugin.json` or `marketplace.json` as a plugin manifest.

The file name is how you choose. Name the file `marketplace.json` for the marketplace checks, or `plugin.json` for the plugin manifest checks, and `claude plugin validate` stops deciding by fields:

```bash
claude plugin validate ./marketplace.json
```